**What runs an MCP tool's handler**

Text such as `Rolled 3d20: [16, 10, 20] total=46` originates in the handler of `roll_dice`, the one tool on the JavaScript quickstart MCP server for Claude:

```js
async ({ sides, count }) => {
  const rolls = Array.from({ length: count }, () => 1 + Math.floor(Math.random() * sides));
  const total = rolls.reduce((a, b) => a + b, 0);
  return { content: [{ type: 'text', text: `Rolled ${count}d${sides}: [${rolls.join(', ')}] total=${total}` }] };
}
```

The returned `content` travels back on the `data` line of a server-sent event. To trigger the handler, a client sends params of `{"name":"roll_dice","arguments":{"sides":20,"count":3}}`, identifying the tool and its inputs. The method carrying those params, used by Claude whenever it invokes a tool, is `tools/call`.